**Code review: a Python parser for Security posture attestation activities**

A teammate submitted this handler for `org_security_control_attestation_updated` activities, which the Compliance API's Activity Feed records when an attestation on the Security posture page changes:

```python
def normalize(activity):
    if activity["action"] not in ("attested", "changed", "renewed", "cleared", "lapsed"):
        raise ValueError("unknown action")
    return {
        "status": activity["status"],
        "previous_status": activity["previous_status"],
        "value_changed": activity["action"] == "changed",
    }
```

**Unknown values.** The five listed actions are the documented ones, but a consumer should pass through any unlisted value of `action`, `control`, or another field. Raising an error drops such events. Unexpected fields should be ignored.

**Missing keys.** Direct indexing fails on ordinary activities: `status` is absent when the attestation was cleared, and `previous_status` is absent when `action` is `attested`. A missing key and a `null` value must be treated alike, and `dict.get` returns `None` for both.

**The `changed` shortcut.** A `changed` activity normally means a save with another value. With a `created_at` on or before October 23, 2026 (UTC), it can also record a save with the same value, in which case `status` equals `previous_status`. Comparing the two fields catches that case.

```python
def normalize(activity):
    action = activity.get("action")
    status = activity.get("status")
    previous = activity.get("previous_status")
    return {
        "control": activity.get("control"),
        "action": action,
        "status": status,
        "previous_status": previous,
        "value_changed": action == "changed" and status != previous,
    }
```

When present, both status fields take `completed`, `accepted_risk`, or `control_failed` as their documented values. The revised function forwards any other value unchanged.